**Setup token rule for rerunning MCP tunnel setup**

A setup token is a credential that an Owner provides for a Claude Enterprise MCP tunnel's setup component. When you rerun setup to correct a domain or ID on an install whose server certificate setup issues, a valid setup token is needed only if you got one for the correct tunnel. Should the run fail, correct the setup error and repeat the same command or, with Argo CD, the sync. For research preview tunnels, this applies on release 3.0.0 or later.